**Tree reads come before screenshots**

A tree read, meaning a `read_page` call that returns the accessibility tree, is the advised first observation in Claude's browser use tool (`browser_toolset_20260801`). For a typical page it often uses fewer input tokens than a screenshot, and it hands Claude element references such as `ref_3` that can be acted on right away. The advice has a limit: `screenshot` remains the correct member when the question concerns visual layout, images or rendering state.